**Q: I'm new to Cowork in Claude Desktop, and a message popped up explaining workflows right before Claude started one. Will I get that every single time?**

No, it was designed as a one-time prompt. Claude Desktop v1.15962.0, released on 2026-06-25, added it to Cowork. The prompt appeared before Claude ran a dynamic workflow, and its purpose was to explain what workflows do. Since it was a one-time prompt, it is worth reading when it shows up, and you shouldn't expect it ahead of each later workflow. The same release also improved the time it took to start a Cowork session.